**Q: Can I create and delete my organization's API keys from code with the Anthropic Rust SDK?**

Not through `client.organization().api_keys()`, because that accessor has neither a create method nor a delete method. It offers exactly three operations. `list(ApiKeyListParams)` sends `GET /v1/organizations/api_keys` and returns a `Page<ApiKey>`. `retrieve(ApiKeyRetrieveParams)` sends `GET /v1/organizations/api_keys/{api_key_id}` and returns one `ApiKey`. `update(ApiKeyUpdateParams)` sends `POST /v1/organizations/api_keys/{api_key_id}` and also returns an `ApiKey`. Rust code using this accessor can view and modify keys that already exist, but it cannot add or remove them.